**We built a replacement environment for Claude Managed Agents and figured we'd delete the old one right away and let its sessions wind down. Does that plan work with the Java SDK?**

The delete step won't work. `client.beta().environments().delete(...)` succeeds only if no sessions reference the environment, and yours still has some. Archiving fits this situation: the environment becomes read-only, and the sessions that already exist continue.

```java
// Read-only from now on; existing sessions continue
client.beta().environments().archive(environment.id());

// Only if no sessions reference it
client.beta().environments().delete(environment.id());
```

Both calls are in the beta namespace of the Anthropic Java SDK. For your migration, archive the old environment now and reserve `delete` for one that no session references.